An organization with an API account that wants its API keys tied to a particular account has two options in the Claude Console, according to Anthropic's changelog. When the key should stand for an individual user, the option is called a personal key. When it should stand for a service account, the option is called a service account key.